An associate at a law firm juggles rule comparisons for several clients. He wants to know where each result will be saved and whether notes on one engagement could be pulled into work on another.

The policy-diff skill in Anthropic's claude-for-legal repository (regulatory-legal plugin) sets rules for this when matter workspaces are enabled. It tells Claude to load the active matter's `matter.md` file, which holds context and overrides specific to that matter. Outputs are to be written to the matter's own folder:

```
~/.claude/plugins/config/claude-for-legal/regulatory-legal/matters/<matter-slug>/
```

On reading across engagements, the instruction is firm: Claude is never to read another matter's files unless the `Cross-matter context` setting is `on`. These rules apply only with matter workspaces enabled; for in-house users the default is disabled, and practice-level context is used instead.